**We're adding a batch of Google Cloud projects in Anthropic's Verification Portal and just ran into "Account limit reached". Is something wrong with this particular project, and how do we link the rest?**

The message is about your organization's count, not about that project. It means that your organization already has the most accounts that it can link on the cloud you selected, which here is Google Cloud.

To link more accounts, contact your account team or Anthropic support. One special case applies: if you see the message while re-entering an account that's already linked in order to grant access again, contact Anthropic support and tell them that the account is already linked.